# Design note: offering the iOS Simulator in Code on Claude Desktop on 3P

**Context.** A mobile team uses Claude Desktop on 3P (third-party) and wants Claude to build and run its iOS app. The work happens in Code, the surface where Claude writes and runs code. Code is governed by the boolean `isClaudeCodeForDesktopEnabled` ("Allow Code", since 1.2581.0), which defaults to `true`.

**Proposed setting.**

```json
{ "iosSimulatorEnabled": true }
```

This boolean, named "Allow the iOS Simulator" in the app and available since 19.9903.0, makes the simulator appear in Code. The Mac needs macOS 15 or later and Xcode.

**Where the tools run.** Claude's simulator tools do their building and running outside Code's sandbox. Three keys that an administrator might expect to apply do not limit them: `allowedEgressHosts`, `allowedWorkspaceFolders` and `blockReadsOutsideWorkingDirectories`. A build executes the project's scripts. The simulator uses the Mac's network and is able to open files in the home folder.

**Where the data goes.** Screenshots and app debugging data are sent to the team's model provider.

**When the user is asked.**

| Situation | Behavior |
| - | - |
| Builds and launches | Ask for permission |
| Auto mode | A safety check decides |
| Bypass mode | Never asks |
| Taps and typing, once allowed | Do not ask |

Auto mode is the default unless `autoModeEnabled` is `false`. A deployment that enables the simulator and leaves `autoModeEnabled` alone therefore has the safety check deciding on builds and launches by default.